A genealogy agent pulls census pages and parish records through tool calls over long sessions, with old lookups removed automatically to free up room. On Claude Sonnet 5.5 its family trees came out complete. On Claude Sonnet 5.6, birth dates found early in a session go missing.

The automatic removal is context editing, a beta feature that can clear old tool results from a conversation. Claude Sonnet 5.5 receives a warning before results are cleared. Claude Sonnet 5.6 gets none, so an agent that counted on that warning as its cue to take notes can lose data without any API error.

The developer should check that the agent saves what it needs in time, for example by instructing it to record names and dates right after each lookup, and then test a session long enough for clearing to occur.